**Continuing an interrupted Google Drive upload**

When a transfer to Google Drive breaks off, the client asks how far it got by sending a `PUT` with `Content-Range: bytes */<total>`, then resumes. That works because the upload belongs to a session. Its URI came back in the `Location` header of the opening request, which carried the metadata JSON plus `X-Upload-Content-Type` and `X-Upload-Content-Length`. Content goes to the session URI by `PUT`, whole or in chunks sized in multiples of 256 KiB with `Content-Range`. The google-drive-api skill in Anthropic's claude-tag-plugins documents this Drive API v3 mode, opened with `POST ?uploadType=resumable`.